# How to Gather Data for a Growth Pulse

These steps follow the first stage of growth-pulse, the skill in Anthropic's Small Business plugin that checks whether an owner's growth engine is working. A connector is a link between Claude and an outside business tool.

**1. Send every connector call at once.** The skill tells Claude to dispatch all calls in a single parallel batch, with `reference/data_sources.md` supplying the mapping from metric to tool. Its reason is that serial pulls produce "a wait nobody sits through twice."

**2. Take the right data from each tool.**

- HubSpot: deals by stage, new contacts, lead source, win rate, cycle time and stalled deals.
- PayPal, Stripe and Square: revenue trend, transaction counts and refunds.
- Shopify: orders, SKU-level revenue and repeat purchase rate.
- QuickBooks: realized revenue, the number the books agree with.
- TikTok Ads: spend, impressions, clicks, results and cost per result for each campaign, fetched through the native connector's `report_integrated_get` for the last 7 days against the prior 7. This puts paid spend next to the sales it claims to drive.
- Mailchimp: campaign, e-commerce and audience-growth analytics, including revenue attribution on campaigns.
- Gmail or Microsoft 365: inbound inquiry volume and response times.
- Public reviews: recent ratings and review text, found by web research.

**3. Log failures and keep going.** When a tool returns an error or is not connected, Claude is to record that and continue. The skill is built to say something useful with one connector and something excellent with six.

**4. With nothing connected, ask for files.** Zero connectors is a supported path. Claude should say so plainly, request exports such as a CRM deal export, a sales report or an ads performance CSV, and build the same pulse from them without stalling.